When a clock error exceeds the time window under analysis, any correlation drawn inside that window is unsafe. An illustrative example in Claude for Manufacturing makes the point with naive historian timestamps (no timezone attached) and a 47-minute skew not re-checked since an export path changed. The rule behind the example comes from the `root-cause-capa` skill: if alignment is unverifiable, Claude is to decline the correlation outright, with neither approximate matching nor hedged wording as a substitute.